# Troubleshooting Claude Tag: a channel went private, but its notes still appear elsewhere

**Symptom.** #data-eng was switched from public to private in Slack. Someone asks Claude Tag a question in #analytics, and Claude still applies a convention it learned in #data-eng.

**Cause.** Claude Tag keeps channel notes, which apply to one channel and are read while working there, and workspace notes, which apply across the workspace and are read in every channel, private ones included. Any public channel can contribute to the workspace notes. While #data-eng was public, Claude saved the convention as a workspace note, and making the channel private doesn't remove it. Had the convention been a channel note, it would have stayed in #data-eng's own notes.

**What the switch leaves alone.** Channel notes remain with the channel when it moves between public and private in either direction. Claude goes on reading them and adding to them there.

**Fix.** If the workspace note shouldn't stay shared, ask an Owner in your Claude organization to delete it from the workspace's memory files in Claude Tag admin settings (claude.ai/admin-settings/claude-tag). Owners can view, edit, or delete the memory files of a workspace and its channels. Channel memory needs no Owner: anyone in the channel can save, read, and correct it by talking to Claude there.

**If the switch just happened.** The limits on memory don't start the moment a public channel becomes private. They apply after Claude receives the change from Slack and finishes processing it, and Claude can keep following the earlier rules until then. The same delay applies when a guest joins a channel.